Before changing anything in an Opus agent's system prompt, check one condition: has the Opus model actually skipped its advisor on tasks that a consult would have improved? If not, leave the prompt alone. If so, the workload is under-calling, and Anthropic has a short piece of prompt text for that case. This is the Opus checkpoint block for the Claude API's beta advisor tool, which lets an executor model ask a higher-intelligence model for guidance, and it is not intended as a standard inclusion.